A doctoral student named Tobias heard at a lab meeting that Claude can reach hundreds of scientific tools, and he wants to know where to switch that on and what he has to install.

What he heard about is the ToolUniverse integration, which gives Claude a library of 600+ vetted scientific tools. It is available as a desktop extension in the Claude Desktop App, and it depends on Claude's ability to use local connectors through a desktop extension. So Tobias first downloads the Claude Desktop App and then installs the ToolUniverse extension from inside it.

If his lab is on a Team or Enterprise plan that uses the Desktop Extension Allowlist, which restricts the extensions users can access, an Organization Owner must add it first: Admin settings > Connectors, the "Desktop" tab, "Browse", search for "ToolUniverse", select it, then "Add to your team".